A ham radio operator has finished a weather ticker for his pocket computer. He doesn't want to wipe and reinstall the firmware just to try it, and he can't remember which port name the device uses.

The cardputer-buddy skill in the cwc-makers plugin gives one command for pushing a new app to an M5Stack Cardputer-Adv without re-flashing. With his file in `buddy/device/apps/` of the local `build-with-claude` clone, he runs:

```bash
python3 onboard/scripts/install_apps.py --port <PORT> --src buddy
```

`<PORT>` is whatever `detect.py` reported on its last run. The skill's examples of port names are `/dev/cu.usbmodem1101`, `/dev/ttyACM0` and `COM3`. If detection last reported `COM3`, his command becomes:

```bash
python3 onboard/scripts/install_apps.py --port COM3 --src buddy
```

The ticker appears in the launcher menu on the device's next boot.